A machinist who also prepares quotes opens a blank design in Fusion, hands Claude a drawing and says to build the part right there, since the file has nothing in it.

Step 7 of the `rfq-to-quote` skill in the Claude for Manufacturing plugin does not build there. Create-from-scratch modeling always happens in a new document that the step creates itself, named for the inquiry, line and revision:

`<inquiry>_L<line>_<part>_R<rev>`

The new document's name is reported. The rule holds even when the open document is empty, for two reasons: it is the user's document, and a replayed script has been seen to land geometry in an "empty" one. The step also never builds in a document that holds anything else, and never in a customer's file.